The policy-monitor skill in Anthropic's claude-for-legal repository sets the scope of a sweep from the `Last policy sweep` date in the `## Outputs` section of its config, scanning only output files dated after it. When no date is recorded, it scans every file and notes "First sweep — scanning all outputs." When the outputs folder is empty or holds nothing new since the last sweep, it reports that the AI policy appears current with recent practice and gives the date of the next scheduled sweep.